**`available_tools_limit_exceeded` for tools defined after the first user message**

`available_tools_limit_exceeded` is returned in `error.details.error_code`, with a 400 status, when tools defined after the first user message outgrow either of two caps. Under the Claude Messages API's `inline-tools-2026-09-15` beta, no more than 10,000 of them may be available after any message, and the definitions of those still available may total no more than 4 MB (4,194,304 bytes). Both caps look at what remains available after each message. The same code is also used for limits on deferred tools and on rendered tool text.